**Coming from years of AWS work: who controls throughput on Claude Platform on AWS, and is it just a tokens-per-minute quota I raise on the AWS side?**

Anthropic controls it directly, and AWS quota systems aren't involved. Limits come in usage tiers, which are fixed steps. Each tier bundles rate limits with a monthly spend cap, so moving up a tier raises your rate limits and your cap together.

A second constraint also applies. Ramp limits cap how fast your organization's token usage on a given model can grow, so the pace of an increase matters as well as its size. Keep that in mind when shifting a large workload onto a model.